**Q: Some Workspaces in my `anthropic_workspaces` output show a `user_profile_id` and others show null. What does that field mean for the requests we send?**

The `user_profile_id` attribute, returned by the `anthropic_workspaces` data source of the Anthropic Terraform provider, is the ID of the user profile attached to that Workspace. A null value means that the Workspace has no user profile. The field matters for your traffic because of one rule: every inference request sent through a Workspace that has a user profile must name that profile. For any Workspace where the value is not null, the ID shown there is the profile that your inference requests need to name.